**Under what conditions does Claude Code tell a gateway to revoke tokens when a developer signs out?**

Two conditions must hold. The gateway's discovery document has to advertise a `revocation_endpoint` on the same scheme, host, and port as the gateway URL, and the developer's machine has to run Claude Code v2.1.275 or later. Then `/logout`, besides deleting the local gateway credential, sends the stored tokens to that endpoint so the gateway can end the session on its side.

The request is best effort: sign-out finishes on the developer's machine whether or not the endpoint answers. The Claude apps gateway server in the `claude` binary advertises no such endpoint, so signing out from it is local only.